# Timeline of Anthropic's Chartography runs, August to October 2026

Chartography is a chart-reading benchmark that Surge AI published in 2026. Anthropic ran all 100 released questions through its own implementation on Claude Managed Agents, in the standard cloud sandbox. Where a working model (the executor) could consult a second model, that second model was set up as the Managed Agents advisor. The runs span two months and different platform settings, so each score belongs with its date.

**August 6 and 9.** Claude Opus 5 ran with no advisor.

**August 24.** Claude Fable 5.1 ran alone under the platform's launch serving settings, twice per effort level. It scored 62.5 at `low` and 67.5 at `medium`. Six attempts were given a 0 because they reached the 15-minute session cap, and in each run Claude Opus 5 answered two charts after a safety refusal.

**August 30.** A low-effort Claude Opus 5 executor ran with a Fable 5.1 advisor under those same settings. Of the advisor's 219 replies, 4 came from Opus 5, each time because a production safety filter had stopped the reply from Fable 5.1.

**September 20.** Claude Opus 5.5 ran at `low`, with server-side fallback turned off and a safety classifier judging every tool call. Alone it scored 70, 68 and 68. With a Fable 5.1 advisor configured it scored 59, 63 and 63.

**October 7.** Fable 5.1 ran alone three more times, now at its default effort, `high`, with the implementation and platform settings of the Opus 5.5 runs. Scores of 82, 79 and 79 gave a mean of 80.0, which is the figure intended for comparison with the Opus 5.5 advisor pairing.